**Side-by-side translation: one Claude request, from PHP into Ruby**

A small agency is rewriting a PHP utility in Ruby. The utility sends a prompt to `claude-opus-5-6` through the Claude Messages API and prints the answer. Here is the original, written with the Anthropic PHP SDK:

```php
<?php
require 'vendor/autoload.php';

use Anthropic\Client;
use Anthropic\Messages\Model;
use Anthropic\Messages\TextBlock;

$client = new Client();

$message = $client->messages->create(
    model: Model::CLAUDE_OPUS_5_6,
    maxTokens: 1000,
    messages: [['role' => 'user', 'content' => 'Suggest a name for a bakery.']],
);

foreach ($message->content as $block) {
    if ($block instanceof TextBlock) {
        echo $block->text . PHP_EOL;
    }
}
```

The same logic in the Anthropic Ruby SDK:

```ruby
require "anthropic"

client = Anthropic::Client.new

message = client.messages.create(
  model: Anthropic::Model::CLAUDE_OPUS_5_6,
  max_tokens: 1000,
  messages: [{role: "user", content: "Suggest a name for a bakery."}]
)

message.content.each do |block|
  puts block.text if block.is_a?(Anthropic::Models::TextBlock)
end
```

Four things change in translation. The constructor `new Client()` becomes `Anthropic::Client.new`, and neither version passes arguments to it. PHP's named argument for the token limit is camelCase, `maxTokens`, and the Ruby keyword is snake_case, `max_tokens`. The model constant keeps its name, `CLAUDE_OPUS_5_6`, but moves from `Anthropic\Messages\Model` to `Anthropic::Model`.

The fourth change is the type check. A response's `content` is a list of content blocks, and both programs print only the blocks that hold text. PHP tests `$block instanceof TextBlock`, using the class `Anthropic\Messages\TextBlock`, inside a `foreach`. Ruby iterates with `each` and tests `block.is_a?(Anthropic::Models::TextBlock)`.

Watch the Ruby namespaces when typing from memory: the model constant sits under singular `Anthropic::Model`, while the text block class sits under plural `Anthropic::Models`.